COOP and COEP are the short names for two HTTP response headers, Cross-Origin-Opener-Policy and Cross-Origin-Embedder-Policy. The Web SDK Embedding guide in the Zoom plugin for Claude lists both as required when a Zoom web SDK is embedded cross-origin with SharedArrayBuffer. COOP takes the value `same-origin` and COEP takes the value `require-corp`:

```
Cross-Origin-Opener-Policy: same-origin
Cross-Origin-Embedder-Policy: require-corp
```